**Is tool search worth anything for a small toolset, or only once the list gets huge?**

Anthropic's numbers show the gain arriving with size. On August 19, 2026, it ran a 20-issue triage job on Claude Sonnet 5 with prompt caching on and totals of 7, 17, 52, 102, 252 or 502 tools.

With every definition loaded, a run cost $0.55 at 7 tools and $1.02 at 502, although the added tools were never called. With the added definitions marked `defer_loading` behind tool search, a run cost $0.55 to $0.56 at every size. That is about level at 7 tools and 45% less at 502. No run used tool search or a catalog tool, so the saving reflects unused definitions.